**Worked example: tidying a folder with the Google Drive API v3**

An agent using the google-drive-api skill, from the google-drive plugin in anthropics/claude-tag-plugins, is asked to move some files out of a folder and discard others. The calls below follow that skill's endpoint reference.

First it lists the folder with `GET /files`. Membership in a folder is tested with the `in` operator, which `owners`, `writers` and `readers` also use, while `trashed` is compared with `=` or `!=`.

```
q:        'FOLDER_ID' in parents and trashed = false
orderBy:  folder,modifiedTime desc,name
pageSize: 100
```

The `orderBy` value has three comma-separated keys, and ` desc` makes the middle one descending. To sort by storage use instead, the agent could choose `quotaBytesUsed`, another accepted key. A `pageSize` of 100 is the maximum according to the reference; a bigger number is clamped, so the agent pages with `pageToken`. If the folder's files carried custom properties, a `has` term such as `properties has { key='x' and value='y' }` could narrow the list.

To relocate a file, the agent updates its metadata with `PATCH /files/{fileId}`, which has the params `addParents`, `removeParents` and `supportsAllDrives`. Changing the file's content would instead require the `/upload` host.

To discard a file, the agent sends this body with the same `PATCH` call:

```
{"trashed": true}
```

The reference prefers this to `DELETE /files/{fileId}`, which bypasses the trash and removes the file permanently. The separate call `DELETE /files/trash` empties the user's trash.